Screenshots of settings are how one podcast-hosting startup remembers which tools its show-notes agents can reach. Now the team wants to return to last month's server version and needs a dependable inventory first.

On self-hosted Claude Managed Agents, those agents use workload authorization grants (WAG, in beta), which let the server obtain an OAuth access token for each agent. Each grant is configured through a `wag` credential stored in a vault. Before rolling back an upgrade, the team saves the API's record of every active `wag` credential.

The caller matters. It has to be able to read every vault, such as a caller with the `admin` role. The saved records are useful afterward because a restore can remove a `wag` credential, and on a release that has grants the team must replace each credential that is missing or changed.